The event `ID` field is the deduplication key when a Go client reconnects to a Claude Managed Agents session. IDs from the listed history fill a `map[string]struct{}`. During the live tail, an event whose `ID` is present in the map is skipped, and a new event has its `ID` stored before any handling takes place. Here `history` is the `ListAutoPaging` iterator and `stream` comes from `StreamEvents`.

```go
seenEventIDs := map[string]struct{}{}
for history.Next() {
    seenEventIDs[history.Current().ID] = struct{}{}
}

for stream.Next() {
    event := stream.Current()
    if _, seen := seenEventIDs[event.ID]; seen {
        continue
    }
    seenEventIDs[event.ID] = struct{}{}
    // handle the event
}
```